**`/doctor` and the skill listing**

Running `/doctor` in Claude Code shows how much context the skill listing uses and which skills contribute most to it. The skill listing is the set of skill names and descriptions that Claude sees each turn, capped at a share of the context window by the `skillListingBudgetFraction` setting. The output is useful when you are deciding whether to raise that fraction above its default of `0.01`.

```text
/doctor
```